A legal team that wants regulatory feeds watched, new rules compared with its policy library, comment deadlines and open gaps tracked, and a written digest waiting on Monday morning can get all of that from a single add-on in Claude Cowork. Legal teams have twelve practice-area plugins to choose from, and the one built for regulatory change is called Regulatory Legal. Where an admin manages plugins, it may not be available yet.